**I never get images from my MCP tool through the Claude API, not once. Are there setups where it simply can't work?**

There are four cases in which the MCP connector (the Messages API beta for calling remote MCP servers) always omits images from tools:

- The request lacks the `mcp-client-2026-11-21` beta header.
- The tool reports an error.
- The model is Claude Mythos Preview, or a Claude 4.7 or earlier model.
- You're on a Microsoft Foundry deployment hosted on Azure.

In each case a `text` block stands in for the image and the response continues, so no failed request alerts you. Check the header first, since `mcp-client-2026-09-15` and `mcp-client-2025-11-20` don't return tool images. Then check the model: `claude-opus-4-7` and `claude-sonnet-4-6` work with the connector but get no tool images.